A deny rule that fires only when the tool's name, its toolset, and an argument all match will let the call through once any of them is missing or different. That is a real risk for Claude Enterprise organizations using Inference hooks, because the same tool can be labeled differently across products and conversations, and labels change. Safer rules deny on one match, search every part of `input`, define an outcome for unseen names, and get compared regularly with logged traffic. The protocol specifies which fields exist, not the values of `tool_name`, `input`, or `tool_info`.